Whether a `tool_result` block closes a tool call on the Claude Messages API depends on its `status`. When the value is `"running"`, the call stays open and awaits a further result. Every other `tool_result` block finishes the call. The async tools feature, which lets a slow call be answered before its work is done on select models such as Claude Sonnet 5, names the first kind a running result and the second kind a final result.